**`spring.ai.mcp.client.streamable-http.connections.server1.url`**

`spring.ai.mcp.client.streamable-http.connections.server1.url` is an example of the connection URL property that points the Spring AI client for the Model Context Protocol (MCP) at a remote server over the Streamable HTTP transport. In a Java application's properties it looks like this:

```properties
spring.ai.mcp.client.streamable-http.connections.server1.url=http://localhost:8080
```

The Java quickstart client uses MCP protocol version 2025-11-25, so it connects to servers that accept that version and not to those accepting only 2026-07-28.